`tool_result` and `document.source` blocks in the Claude API came under a new cache control rule on May 1, 2025: cache control had to be specified directly in the parent `content` block. Anthropic kept one allowance for backward compatibility. If the API detected cache control on the last block in `tool_result.content` or `document.source.content`, it applied that cache control to the parent block automatically. Cache control on any other block inside those two lists resulted in a validation error.